A size cut of 40–60% is typical, by the account of Anthropic's claude-desktop-buddy README, when the GIFs for a custom desk pet are compressed with one command. The saving matters because a character pack, meaning the folder of GIFs and its manifest, has to stay under 1.8MB in total. The command the README gives is `gifsicle --lossy=80 -O3 --colors 64`.